**When the agent asks for a transaction that does not exist**

If the fraud review agent from the Claude Cookbook, running on Claude Managed Agents over MongoDB Atlas, passes an unknown `transaction_id`, it gets an ordinary tool result describing the problem rather than a raised exception. The Python handler checks the lookup and answers with a dict:

```python
txn = coll.find_one({"transaction_id": transaction_id})
if not txn:
    return {"error": "not_found", "transaction_id": transaction_id, "similar": []}
```

This version, with its empty `similar` list, belongs to `hybrid_search_similar_frauds`. The handler behind `get_transaction` does the same thing without the `similar` key.